New Code sessions over SSH and in WSL changed their start time in Claude Desktop v20.3155.1 (2026-12-24) for third-party (3P) deployments. Claude Code can start there as soon as a person types in a trusted folder. Two consequences follow even if nothing is sent: hooks and MCP servers can run there, and the host gets the credential for the organization's model provider.